`anthropic.claude-haiku-5-5` is how the `bedrock-mantle` endpoint of Amazon Bedrock identifies Claude Haiku 5.5. It takes over from `anthropic.claude-haiku-4-5`, the Claude Haiku 4.5 ID on that endpoint. To learn which regions serve Claude Haiku 5.5 on `bedrock-mantle`, or on the `bedrock-runtime` endpoint, consult the model card that AWS publishes for Claude Haiku 5.5.